Tomás just joined a grocery delivery startup and was asked to give its assistant meal planning, but he opened an empty project that has no assistant code yet. The `/add-commerce-flow` command in the commerce-builder Claude Code plugin, which adds one flow to an existing commerce agent, begins by locating two things. The first is the reference repository, `anthropics/commerce-agents`, which can be the current repo, a local clone or a fresh clone. The second is the user's agent: its skills directory, its backend and its config. A project created by `/scaffold-commerce-agent` has all three.

In Tomás's empty project there is no agent to extend, so the command tells Claude to stop and suggest `/scaffold-commerce-agent`, which scaffolds a shopping agent, a merchant agent or both on the reference packages. Once that agent exists, he can run `/add-commerce-flow planning-goals`.